**Q: I'm new to the Claude Cookbook content moderation notebook. When the rule validator complains, what do the errors look like, and am I supposed to fix them by hand?**

During a live compile you don't fix them yourself. The Python pipeline in "Content policy enforcement with Claude" has Claude turn policy prose into JSON rules, runs `validate_document` on the result, and sends the exact error messages back to Claude as a fix-only turn. Each message names where the problem is (rule id plus the part of the rule) and lists the valid options. Two examples, with the option lists shortened here:

```
bad1.when: unknown field 'creative_has_disclamer' (available: [...])
bad2.when: 'liquor' not in enum for 'ad_category': [...]
```

The first lists the schema's fields, such as `disclaimer_present`; the second lists the allowed categories, such as `alcohol` and `gambling`.